**Correct syntax, correct key, still refused**

A delete can be properly formed and sent with an authorized key, yet fail because of the condition the resource is in, for example a classic project with chats attached. The body of that Claude Compliance API failure says `invalid_request_error`, exactly as it does for a 400 Bad Request, which makes the type useless for telling them apart. Look at the status line instead. This state-related refusal is 409 Conflict, and the remedy is to resolve the conflict before retrying.